**Q: I always thought the webhook `unwrap` helper only parsed the payload. After upgrading the PHP SDK, is it checking signatures?**

Yes. Version 0.45.0 of the Anthropic PHP SDK (2026-08-31) changed `unwrap` in beta webhooks so that it verifies webhook signatures. If your handler was written against 0.44.0 or earlier and treats `unwrap` as a plain parser, review it with that change in mind.

The same release added `parse_unverified` to beta webhooks, which is the parsing counterpart without verification. Use `unwrap` when you want the signature checked. Separately from webhooks, version 0.45.0 added support for organization compliance settings in the Admin API.